Parity across runtimes is the need that leads a Zoom Team Chat developer to a sample written in more than one language. Such a sample helps with comparing auth and verification patterns, although the features covered often drift from one language to another. This profile is what the Team Chat sample comparison in the partner-built Zoom plugin, from Anthropic's knowledge-work-plugins GitHub repository, gives for the multi-language sample.